**Porting guide: moving a multi-turn chat from the `xlsx` Skill to your own Skill**

Suppose a sales-analysis chat, written with the Anthropic Python SDK and `claude-opus-5-6`, uses Anthropic's pre-built `xlsx` Agent Skill, and you want to substitute a custom Skill that you uploaded. Agent Skills run in a code execution container through the Messages API, and container reuse works for both kinds of Skill.

**What you edit.** Only the entry in `skills` changes, from `{"type": "anthropic", "skill_id": "xlsx", "version": "latest"}` to `{"type": "custom", "skill_id": "skill_01AbCdEfGhIjKlMnOpQrStUv", "version": "latest"}`.

**What you leave alone.** A follow-up still contains three messages: the first user message, an assistant message made of the earlier response's text blocks joined with `"\n"`, and the new question. Execution state travels through the container ID, which you send along with the `skills` list and the code execution tool. Here `client` is an `anthropic.Anthropic()` instance and `response1` is the reply to the first message, made with the same custom Skill:

```python
response2 = client.messages.create(
    model="claude-opus-5-6",
    max_tokens=4096,
    container={
        "id": response1.container.id,
        "skills": [{"type": "custom", "skill_id": "skill_01AbCdEfGhIjKlMnOpQrStUv", "version": "latest"}],
    },
    messages=[
        {"role": "user", "content": "Create a sample sales dataset and analyze it"},
        {"role": "assistant", "content": "\n".join(
            block.text for block in response1.content if block.type == "text"
        )},
        {"role": "user", "content": "What was the total revenue?"},
    ],
    tools=[{"type": "code_execution_20250825", "name": "code_execution"}],
)
```

**Where the ID comes from.** The response's `container` object gives you the container's `id` together with its `expires_at` timestamp. The `id` field next to `skills` is also where the value belongs when you resume after a `pause_turn` stop reason, which marks a paused long-running Skill operation.